**Q: How does Braintrust's leadership think AI affects the human side of hiring, and bias?**

Elena Luneva, Chief Product Officer at the recruiting platform Braintrust, argued in Anthropic's case study that AI improves both. On the human side she said: "AI is actually making things more human. You get rid of the fluff, the box-checking, the vanilla questions and recruiters can focus on finding the right person for the job." On bias she claimed: "With LLMs or AIs, there's no bias from past experiences, so you get built-in diversity by seeing previously unseen candidates." These are Luneva's views, offered as Braintrust described its excitement about Claude's potential to reduce hiring bias.